A student contributing to the Anthropic SDK for Ruby for the first time has to name a new public option by hand and is unsure how to capitalize abbreviations and brand names. `REVIEW.md` in anthropics/anthropic-sdk-ruby sets casing rules for new hand-written public names, parameters and options in PascalCase and camelCase:

- An initialism, an abbreviation such as API or ID, must be in capitals, as in `APIKey` and `UserID`, unless it starts a camelCase name.
- A product name that isn't an initialism must keep its capitals, as in `GitLab`.

A word in the wrong case is reported as Important. There are two exceptions: the name overrides or implements an existing one, or it is the same option on another client. Since his option is new and fits neither exception, he follows the two rules.